**Order of parts in a 40k-token prompt? I have a transcript, instructions, samples, and a question.**

Transcript first. A 40k-token prompt falls under long context prompting, which covers large documents or data-rich inputs of 20k+ tokens. For prompts of that size, place the long documents and inputs near the top, above your query, your instructions, and your examples. This ordering improves performance across all Claude models, so you don't need a separate layout per model.

```text
{{TRANSCRIPT}}

{{INSTRUCTIONS}}

{{EXAMPLES}}

{{QUESTION}}
```

The placeholders stand for your own content. Note that the examples and instructions go below the long-form data along with the question.